**Legal hold in Claude for Government**

A legal hold on Claude Desktop conversations is not available to Claude for Government administrators. The admin portal offers no hold, and there is no setting that stops users from deleting their own history. An administrator who needs to keep a copy of a user's history backs up that user's data, copying the folders that hold it with endpoint management tools. Data from the Claude for Government web app is handled as a separate topic.